**The `"!"` prefix in a Claude Approvals `seats` set**

In a Claude Approvals policy file (`.claude/approvals.yml`), `seats` states who has to approve a pull request and how many of them. An item written with a leading `"!"` removes accounts from that set. The `"!pr/authors"` item removes the pull request's authors:

```yaml
seats: [{ count: 1, from: [humans, "!pr/authors"] }]
```

With this set, the one required approval has to come from someone other than the known authors. Without the exclusion, an author with write access can count as a required approver without approving at all.